One Claude model can serve both quick lookups and hard analysis if the token spend per response is adjustable. Spending less buys speed and lower cost at the expense of depth, and spending more buys depth. Since all thinking (Claude's reasoning before an answer) is billed as output tokens, the adjustment affects the bill. The Claude Platform control for this trade is effort, which in Managed Agents is set on the agent's model.